**Referring to selected code in a Claude Code prompt in VS Code**

Suppose you have highlighted a function in VS Code and want your next Claude Code prompt to refer to it. With focus still in the editor, press `Option+K` on a Mac, or `Alt+K` on a Windows or Linux machine. The Claude Code VS Code extension then places a reference to that file and selection in the prompt. Editor focus is a requirement. The command behind the keystroke is called Insert @-Mention Reference.